At a meal-kit company, a question about corporate-account sales makes Claude read billing tables and email campaign fields as well, because every schema was written into one large file.

The file belongs to an Agent Skill, a directory in which `SKILL.md` acts as an overview and points Claude to files that it reads only when needed. For a Skill covering several domains, Anthropic recommends domain-specific organization: each domain's content goes in its own file, so irrelevant context isn't loaded. A sales metrics question requires only the sales-related schemas, not finance or marketing data.

The developer splits the large file and links each piece from `SKILL.md`:

```markdown
**Finance**: See [reference/finance.md](reference/finance.md)
**Sales**: See [reference/sales.md](reference/sales.md)
**Marketing**: See [reference/marketing.md](reference/marketing.md)
```

For the corporate-account question, Claude now needs just `reference/sales.md`. Token usage stays low and the context stays focused on sales.